**The src/components/ directory of @zoom/videosdk-react**

`src/components/` is where `@zoom/videosdk-react`, the official React SDK for the Zoom Video SDK, keeps its React components. The project structure given in the Zoom plugin's React hooks reference lists five of them: `VideoPlayerComponent`, `VideoPlayerContainerComponent`, `ScreenSharePlayerComponent`, `ScreenShareContainerComponent` and `LocalScreenShareComponent`. The package's main exports are in `src/index.ts`, which sits beside the `components/` and `hooks/` directories.

```
src/
├── components/          # React components
│   ├── VideoPlayerComponent
│   ├── VideoPlayerContainerComponent
│   ├── ScreenSharePlayerComponent
│   ├── ScreenShareContainerComponent
│   └── LocalScreenShareComponent
```